**Throwing away old messages while a book is still being scanned**

A library's digitization assistant on the Claude Messages API uses compaction at a token threshold (the `compact_20260112` edit). To save storage, its code deletes everything before each `compaction` block. The developer is now adding page scanning as an async tool, so a call may still be running when the conversation is compacted.

Dropping the messages before a `compaction` block is normally allowed. With async tools, there is an exception: if a call was still running at the block, those messages must be kept so that the call can still accept results. They stay even after the call ends, so finishing the scan isn't a signal to delete them.

The developer records whether any call was running at each block and skips the deletion when one was. Separate compaction rules determine when those messages can be dropped again.